Speed matters to the maker of a smart-lighting voice app, who wants tools to fire as soon as Claude has written the call, before the rest of the turn arrives. Some of the app's tools only read a lamp's status, while others switch lamps on and off.

The Python SDK's tool runner (beta), which executes tool calls for models such as `claude-opus-5-6`, has the option `run_tools_eagerly`; TypeScript names it `runToolsEagerly`. When it is on, a complete call can run before the turn stops. That turn might still end with `schema_enforcement_failed`, the stop reason that models later than Claude 5.5 can give when a response doesn't match your schema. The runner would normally skip that turn's calls, but an eager call has already run. Leave the option off for tools with side effects, such as the switching tools.